Dario tests the approval messages that his chat bot forwards from Claude Code. A multi-line script arrives flattened onto one line, and some odd characters he planted in it no longer show up as he typed them. He suspects his formatting code.

The change happens before his server sees the text. His bot is a Claude Code channel, an MCP server using permission relay, and Claude Code v2.1.211 or later sanitizes the request's `description` and `input_preview` fields before relaying them. It neutralizes direction-override characters, invisible characters, and quote and angle-bracket lookalikes, and it folds each run of whitespace to a single space. Clients before v2.1.211 relay `description` raw. Dario should still treat both fields as untrusted unless he controls the client fleet.

Channels are in research preview, and Team and Enterprise organizations must explicitly enable them.